`includeContext` is a parameter of Model Context Protocol (MCP) sampling requests, and it defaults to `"none"`. Its values `"thisServer"` and `"allServers"` are deprecated (SEP-2596) and will be removed no later than the Sampling feature itself, which is deprecated as of protocol version `2026-07-28`. Servers **SHOULD** avoid both values, for example by omitting the parameter, and **SHOULD NOT** use them unless the client declares the `sampling.context` capability.